**Keeping a shared artifact off Explore**

*Question:* A coworker told me she found my Claude artifact while browsing some page, and I never sent it to her. We're on Enterprise. What page is that, and can I take mine off it?

*Answer:* She most likely saw it on Explore, which is in beta. Explore is a page on the web and in the desktop app where coworkers browse shared artifacts. On Team and Enterprise plans, an artifact shared with everyone in your organization may show up there. To remove yours, open Share and turn off Show on Explore. Coworkers then need the link to find it. The artifact remains shared organization-wide, so if just a few people should see it, share it with only them.